Wind simulations for a bridge engineering firm's assistant routinely take ten minutes or more. The developer runs them as async tool calls on the Claude Messages API, which means a call keeps running while the conversation continues and its outcome is sent afterwards as a late result. The conversation lives on a message thread, and nearly every finished simulation is met with a 404 error.

The cause is the thread's lifetime. A message thread is short-lived, so a call that runs for minutes can outlive it, and the request that carries the late result then returns a 404 error. Async tools are supported on message threads only with limits such as this one.

When most late results would arrive after the thread has expired, as they do for these simulations, send the conversation without `thread`.